**Q: I assume the read-only service account calls in the Claude API accept an Admin API key, and only the write calls need something stronger. Correct?**

No, the reads are held to the same rule as the writes. Every service account endpoint under `/v1/organizations/service_accounts` in the Claude API requires an OAuth access token with the `org:admin` scope, and Admin API keys are not accepted on any of them. That includes creating, listing, getting, updating and archiving service accounts, along with adding, listing and removing their workspaces.

The token comes either from a workload identity federation rule or from logging in with this command:

```
ant auth login --scope org:admin
```